**I've read that Claude Managed Agents isn't HIPAA eligible. Vaults only hold tokens, though, so are they treated separately?**

They aren't. Vaults, the beta feature of Claude Managed Agents for registering third-party credentials and attaching them to sessions by ID, are not eligible for HIPAA. The ineligibility is not specific to vaults: it applies to all Managed Agents sub-features, and vaults are one of those sub-features.

HIPAA status is also separate from zero data retention (ZDR) status, so don't carry one over to the other. The ZDR terms have an exception for self-hosted Managed Agents under Legacy ZDR, whereas the HIPAA ineligibility is stated for all Managed Agents sub-features with no such exception listed.